Hana, a marketing technology administrator, keeps an inventory of every tool that each installed plugin exposes. She is adding a row for the Adobe customer experience plugin for Claude and needs the complete set of names, spelled exactly.

Adobe CX Enterprise Coworker provides nine tools, according to its Claude marketplace listing:

```
ask_aep_agent
core_set_sandbox
core_set_dataview
core_set_sub_org
core_switch_org
core_list_sandboxes
core_list_dataviews
core_list_orgs
core_list_sub_orgs
```

One tool, ask_aep_agent, stands apart, and the other eight begin with core_. Four of those are list tools: core_list_sandboxes, core_list_dataviews, core_list_orgs and core_list_sub_orgs. Three are set tools: core_set_sandbox, core_set_dataview and core_set_sub_org. The remaining one uses a different verb and is named core_switch_org, a spelling Hana should copy as written.